The game studio where Dmitri works has shipped its prototype, and the team's area in the studio's Claude organization is no longer needed. A second team's area is still active but needs a change. Dmitri has both IDs and wants to know which requests to send.

The Claude API addresses a single workspace by its `workspace_id` and offers three operations on it:

```
GET  /v1/organizations/workspaces/{workspace_id}
POST /v1/organizations/workspaces/{workspace_id}
POST /v1/organizations/workspaces/{workspace_id}/archive
```

Get Workspace retrieves it, and Update Workspace is a `POST` to that same path. Archive Workspace is also a `POST`, distinguished by the `/archive` suffix. Dmitri retrieves each workspace to confirm that he has the right IDs, then uses Update Workspace for the active team and Archive Workspace for the prototype.